**An old tutorial says to get JSON from Claude by ending with a half-written assistant message. Is that still the approach for Claude Opus 5.6?**

No. That technique is a prefill, and Claude Opus 5.6 (`claude-opus-5-6`) answers it with a 400 error, as does every model outside the group of Claude 4.5 and earlier models. For JSON that follows a schema, make a `user` message the last entry in `messages` and use structured outputs, set through `output_config.format`. Structured outputs make the response follow your schema.

Don't keep the prefill as a backup on an older model either. Claude 4.5 and earlier models accept a prefill when they aren't retired on your platform, but a Messages API request that carries both a prefill and `output_config.format` gets a 400 error.